Before pasting a token into a Claude Code cloud environment, consider who can see it. Every person who uses the environment is able to read both its setup script and its environment variables, so neither is a suitable place for secrets, and the note under **Environment variables** in the dialog carries this warning. For Anthropic-hosted environments, the better home for any key the agent proxy can attach is a network secret.